A community skill that does something dodgy has to do it in text, and showing that text in full exposes it in a way an AI summary is not relied on to do. On that reasoning, the Legal Builder Hub plugin from Anthropic's `claude-for-legal` repository has its installer present the complete, unsummarized `SKILL.md` of each community skill to the user before it writes anything.